**Decision guide: what to do when the old Sentry × Claude Managed Agents files are missing**

This guide is for people who remember the Sentry example for Claude Managed Agents, Anthropic's hosted agent runtime, from the anthropics/claude-cookbooks repository and cannot find what they used before.

**You are looking for `setup_agent.py`, `update_agent.py` or `agent_config.py`.** These three scripts were removed when the example moved to anthropics/claude-quickstarts, so the current version does not contain them.

**You want to read the code as it was.** Go to commit `a97b9a2` of claude-cookbooks and open `managed_agents/sentry`. That commit holds the last version of the example that lived in the cookbooks repository.

**You want to modify the agent in the current version.** Work in the claude-quickstarts copy, edit the agent's YAML in `agents/sentry-triage/`, and re-run the setup script:

```
./agents/setup.sh
```

That run also re-pins the deployment to the new agent version.

**You are unsure which repository to search.** Ask whether the thing you want is a runnable app or a notebook. Runnable apps belong in claude-quickstarts, and the Sentry example was moved there because it is an app and not a notebook. Notebook demos remain in claude-cookbooks.

**You want a Managed Agents notebook on incident response.** Stay in claude-cookbooks and open `sre_incident_responder.ipynb`, one of the notebook demos that the repository keeps. In it, a pager alert starts a session, which is a run of an agent that persists files, tool state and conversation across turns.